**Starting a session or listing sessions on Amazon Bedrock**

A developer who wants to begin a new Claude Managed Agents session on Amazon Bedrock sends POST to `/anthropic/v1/sessions`; that beta endpoint is named Create Session. To see the sessions as a list instead, the developer keeps the same path and switches the method to GET, which calls List Sessions. Neither call carries a session ID in its path.

```
Create Session: POST /anthropic/v1/sessions
List Sessions:  GET /anthropic/v1/sessions
```